**Session status `running` during a workflow run**

A Claude Managed Agents (beta) session keeps the status `running` for as long as one of its dynamic workflow runs is running. A run is work the agent starts, carried out on threads (separate event streams) that the server creates. During that period the session emits no `session.status_idle`, with one exception: an idle whose stop reason is `requires_action`. That event is sent when no thread is working and one thread is waiting on your client.